**Q: Ugh, I hit Ctrl+C in Claude Code and wiped a long prompt with a pasted screenshot in it. Any way to get it back?**

Press Up on the empty prompt. Claude Code 2.1.288 added recovery for a prompt cleared with Ctrl+C, and it brings the draft back, including pasted text and images.

Two shortcuts for the agents view came in that release as well. Ctrl+F finds a session by name, and Alt+↑/↓ jumps between groups. If those keys don't suit you, both actions, along with rename, can be rebound in keybindings.json.